A Claude API application can pay for output tokens spent on thinking even though its code never asks for thinking. This happens when requests leave the relevant settings out and the chosen model's default runs thinking anyway. The settings involved are `thinking` and `effort`, and a cost review should confirm, in current documentation, how the deployed model behaves when neither one is sent.